"Paste a link or a doc, or give me the short version" is the standard request for any setup answer that runs past one sentence in Anthropic's ai-governance-legal plugin (claude-for-legal repository). The aim is to spare users from re-typing what they have already written. Handbooks, style guides, playbooks, escalation matrices, jurisdiction lists, matter portfolios and company descriptions are presumed to exist already, so the plugin's `cold-start-interview` skill instructs Claude to seek a link or pasted text first and typing from memory second.